**Briefing for reviewing counsel: what an ip-legal triage memo leaves to you**

A triage memo produced by the `/ip-legal:cease-desist` skill (Anthropic's claude-for-legal repository, ip-legal plugin) analyses a cease-and-desist letter that your side received. The skill limits the memo's authority in four places.

**At the top.** A banner headed "READ FOR TRIAGE, NOT OPINION." calls the document an intake scan and options analysis rather than a legal merit opinion. It states that every statute, rule or case cited is flagged for subject-matter expert (SME) verification and that "every merit call is the counsel's, not this skill's."

**At each citation.** Under the heading Legal basis cited, every authority carries two inline tags. One is `[SME VERIFY: applicability / currency / jurisdiction]`. The other records where the citation came from: Westlaw, user provided, model knowledge — verify, or web search — verify. The template instructs readers not to rely on any of these citations without an independent check.

**At the rating.** The claim is graded substantial, debatable, weak or frivolous. The grade is tagged `[SME VERIFY]` and is described as a structured read for routing, so a "frivolous" rating is not an opinion on the merits.

**At the end of the chat.** Claude is told to close the in-chat presentation with a fixed guardrail, reproduced word for word. It says that the memo is triage, not advice, and that the strength assessment is a first read based on the letter alone. Facts the user has not disclosed, registrations that could not be verified and jurisdictional issues are all outside it. An attorney evaluates before the user responds, decides to ignore the letter or commits to a path. A user who is not a lawyer also receives the "find-an-attorney" routing paragraph taken from the skill's send mode.